The day before a pilot, the developer of a construction-bid summarizer wants to confirm that her setup for customer-paid Claude usage is complete. She would prefer to find gaps herself before a contractor hits them.

For Linked billing (beta, Claude API), in which customers pay through their own Claude organization, the OAuth app's page in the Claude Console shows what she needs. She checks that:

* No warning says the app can't authenticate.
* The **Client authentication** tab shows her identity provider and its **Expected audience**, the value her client assertions carry in `aud`.
* That tab also shows the operator service account, which bills customers, and the default workspace, where customer-token requests run.
* The **Permissions** tab has `billing:attribution` turned on under **Billing**.
* **Offline access** is on as well, if she chose refresh tokens.